**Three people, three places to add the brewery's know-how**

A craft brewery has recipe-scaling methods and label-writing conventions that exist nowhere outside the company. An engineer works in Claude Code, a backend service calls the Claude API, and the head brewer only ever opens claude.ai. Each wants Claude to follow the house methods.

Custom Agent Skills are built for this: they package domain expertise and organizational knowledge that Claude uses automatically when a request calls for it. There are three ways to bring one in:

* **Claude Code:** create the Skill there, which suits the engineer.
* **Skills API:** upload the Skill, which suits the backend service.
* **claude.ai settings:** add the Skill there, which suits the head brewer.

Anthropic's pre-built Skills cover PowerPoint, Excel, Word and PDF tasks, so company-specific material like recipe scaling belongs in a custom Skill.